A deadline of November 30, 2026, applied to one Sonnet model on the Claude API: it was scheduled to be retired on that day. The schedule came from a deprecation announcement dated September 30, 2026, which also advised migrating to Claude Sonnet 5.5. To find affected code, search for the retiring model's ID, `claude-sonnet-4-5-20250929`, which identifies Claude Sonnet 4.5.